A developer who wants to find and fix security issues in an application while working with Claude can look to a marketplace plugin built for that job. According to its listing, the plugin does this by using the capabilities of the Snyk platform. It appears in the Claude marketplace under the name Snyk Security, with an "Add to Claude" link.